The handoff report template of the `oncall-handoff` skill, part of the claude-tag-oncall plugin in the GitHub repository anthropics/claude-tag-plugins, bases its prose on guidance in the skill headed "How to write it — simple, for a reader with no context". Every part of the report follows that guidance: plain short sentences, users before metrics, glossed metrics, expanded acronyms, and diagrams and charts posted as their own captioned messages. The writing rules listed in the template itself are format checks layered on top of it.